**Should I run my whole portfolio through Claude on the first try?**

Start smaller. Claude Academy's tutorial on financial analysis workflows advises testing a workflow on smaller datasets before scaling it to a full analysis. The advice covers its three-phase approach of retrieving data, analyzing it and creating a deliverable. The tutorial's own examples are compact: the portfolio performance review uses two holdings (MSFT, AAPL), and the competitive analysis compares three SaaS companies (CRM, NOW and DOCU). For your portfolio, that could mean running a couple of holdings through all three phases first, then extending to the rest. The portfolio approach scales to any holdings where data is available.